**Q: `MonitorInput` says `timeout_ms` is required. Will a `Monitor` call without it get rejected?**

No. In the TypeScript Agent SDK, the exported type marks `timeout_ms` as required because the schema fills in the default of 300000 ms. A call that omits the field still validates. Here is the input type for `Monitor`, the built-in tool that runs a background source and passes its events to Claude:

```typescript
type MonitorInput = {
  description: string;
  timeout_ms: number;
  command?: string;
  ws?: {
    url: string;
    protocols?: string[];
  };
};
```

Although `command` and `ws` are each optional in the type, exactly one must be provided. The `ws` object needs a `url` and may carry a `protocols` string array; that source requires Claude Code v2.1.195 or later.